**When a TRES Finance write hits a locked accounting period**

If the timestamp of a change lands inside an accounting period that is locked, the user may have to unlock that period before going further. The tres-cost-basis skill in the TRES Finance plugin for Claude Code asks Claude to pass this information on whenever a mutation is rejected for that reason. The failure is recognized by its "locked period" error, which the skill covers under its "Locked periods" guardrail.